A client does not have to wait for the agent to finish before sending a message to a Claude Managed Agents session. Messages go into a queue and are handled in the order sent, and events are accepted whether the status is `running` or `idle`. The accepted event types narrow when the session has `stop_reason: requires_action` or is paused with `budget_reached`, cases that generally allow only events resolving in-progress work.